**Large hook output in Claude Code**

Hook output in Claude Code is handled by size as of version 2.1.89. Output over 10,000 characters is saved to disk instead of being injected directly into context. In its place Claude Code supplies the path of the saved file together with a 2,000-character preview of the output.